Choosing the model, writing the system prompt, and attaching tools, MCP servers and skills all happen at the agent level in Claude Managed Agents, a beta feature. The matching fields are `model`, `system`, `tools`, `mcp_servers` and `skills`, and the call that accepts them is `agents.create()`, or `POST /v1/agents` over HTTP. Saving only the identifier afterward is incomplete: keep `agent.version` alongside `agent.id`.